The integrity check opens the CAM path, the Fusion-based timing route in Claude for Manufacturing's quote-build skill. It lists the model's bodies and sketches and fails the step if anything appears that is missing from the geometry estimate's `bodies_after` / `sketches_after`. The same check runs again after the CAM step. Next, the skill creates one setup for each `setups` row, setting stock and stock-to-leave explicitly, and adds operations in `op_seq` order, since they cannot be reordered afterwards.